**Avoiding generic answers from Claude**

Generic answers are what AIs such as Claude tend to give when they have no context about the user's work. Supplying that context anew in each conversation means starting over every time. The alternative is a system that lets the AI reach the information it needs to be most helpful. One method among others is the standing instruction, a direction saved in Claude's Settings for future chats.